**Q: Is there a full sample program for Claude for Foundation Models, ideally one that shows web search? Snippets only get me so far.**

The Swift package's repository, `https://github.com/anthropics/ClaudeForFoundationModels`, contains one at `Examples/ClaudeExample`. It is a command-line target that you can run, and it streams a chat turn into your terminal. For web search, add the `--search` flag, which switches on server-side web search for that turn. One requirement to check before you try it: the example runs only on a macOS 27 host, and macOS 27 is in beta, as is the package itself.